**`always_allow`, `always_ask` and `auto`**

`always_allow`, `always_ask` and `auto` are the three optional nested attributes of `permission_policy` for the `edit`, `glob`, `grep` and `read` tools in `agent_toolset_20260401`. They belong to `anthropic_beta_agent`, the Managed Agents agent resource of the Anthropic Terraform provider, where `permission_policy` controls whether a tool's calls are auto-approved or require confirmation. The resource's schema lists no fields inside any of the three.

```terraform
tools = [{
  agent_toolset_20260401 = {
    configs = [
      { edit = { permission_policy = { always_ask = {} } } }
    ]
  }
}]
```